**ZDR plus `inference_geo` on the Claude API. Compatible?**

Yes, with one caveat. Requests to `/v1/messages` that include `inference_geo` are eligible for zero data retention (ZDR). The caveat is that restrictions apply to Covered Models, so the eligibility isn't unconditional for every model you might call. Check whether your model is a Covered Model before you count on ZDR for those requests.

For context, `inference_geo` is the Messages API parameter behind Claude's data residency feature. It controls where model inference runs for a given request: `"global"` (the default) lets it run in any available geography, and `"us"` limits it to US-based infrastructure. The parameter works only on select models; models from before the Claude 4.6 generation return a 400 error when a request includes it.